**Monitoring a workflow run in a Managed Agents session**

A client following a workflow run in Claude Managed Agents finds the run's `result` on the event that says it ended, `workflow_run.status_ended`. If the server refuses to start a run, or a run has an error, the report comes as `workflow_run.error`. Creation is announced through `workflow_run.created`, activity through `workflow_run.status_running`, and idleness through `workflow_run.status_idle`. Progress within the run is visible phase by phase in `workflow_run.phase_started` and `workflow_run.phase_ended`.